**Q: What goes in `geometry_inputs`, and what if there's nothing to put there?**

On the claude-for-manufacturing intake form, `geometry_inputs` is a per-line list of every file or statement from which the part's shape could be read. Each entry is an object with `name`, `type`, `revision` (string or null) and `source_ref`, the reference to where it came from. The `type` is one of seven values: `drawing_pdf`, `drawing_image`, `drawing_text`, `step`, `other_3d`, `text_spec` or `prior_part_ref`.

The field is required but may be empty. An empty list has a definite meaning: the customer's package carries no geometry at all, and the form says so. The line's `geometry_path` field is classified from this list.